**`allowUIConfigurationProfileInstallation` on Macs running Claude Desktop**

`allowUIConfigurationProfileInstallation` is an Apple device management restriction. Set to `false` on Macs that run a managed Claude Desktop, it leaves the installation of configuration profiles to the organization's MDM. The restriction applies on macOS 13 and later. It has a second effect to plan for: users can no longer install certificates themselves.